"Summarize your progress and pass it to the reviewer" reads a line in the prompt of a coding agent for a fitness-tracker app. The developer wrote it assuming the stronger model sees only what it is handed.

That instruction doesn't match the advisor tool, the beta feature (type `advisor_20260301`, header `advisor-tool-2026-03-01`) through which an executor model consults an advisor model. Anthropic's suggested timing block for coding tasks introduces the tool to the executor this way:

```text
You have access to an `advisor` tool backed by a stronger reviewer model. It takes NO parameters — when you call advisor(), your entire conversation history is automatically forwarded. They see the task, every tool call you've made, every result you've seen.
```

The call carries no arguments, so there is no summary to write. The task, the tool calls and their results reach the advisor automatically, and the developer can replace the old line with this block.